**Q: One of our contractors belongs to another company's Claude organization. Could signing in on our managed laptop switch Claude Desktop over to that company's setup?**

Yes, it could. On Claude Desktop 2.37337.0 or later, a user who belongs to any organization that uses the Enterprise Admin Console can move a device to that organization's configuration by signing in. The organization doesn't have to be yours.

Two keys in the device's managed profile control this. `deploymentMode` prevents the move; devices before 4.16336.0 also need `disableDeploymentModeChooser`. `forceLoginOrgUUID` allows the move only for your organization. If the device uses your own admin console, choose carefully: setting `deploymentMode` to `3p` or `1p` stops it from using the console altogether.